**Signing in to a bootstrap server through Entra ID, Okta or Ping**

An organization that already runs an OIDC provider can have users sign in there before Claude Desktop fetches its configuration from a bootstrap server, the organization's own HTTPS configuration endpoint. Microsoft Entra ID, Okta and Ping fit, as does any other provider that doesn't demand a client secret. The admin sets the MDM key `bootstrapOidc` alongside `bootstrapUrl`, and sign-in then happens in the system browser as an OAuth authorization-code grant with PKCE. This option is called the separate identity provider (PKCE) mode.